Agent Skills are organized folders of instructions, scripts, and resources that extend what Claude can do. On the Claude API they come in two kinds. Pre-built Skills are supplied by Anthropic, and custom Skills are ones that a developer uploads. An application calling the API can use either kind, and custom Skills can also be created and managed through the API.